A developer's environment turns off Claude Code's conversation summarizing for every project. For one repository with very long sessions she wants it back, so she set `DISABLE_COMPACT` in the project's settings file to a value meant to re-enable it. Nothing changed.

Compaction is the step that replaces a long conversation with a summary, and `DISABLE_COMPACT` controls whether it is switched off. Claude Code 2.1.311, released October 26, 2026, made this variable one-directional in two places: settings files, and a mod's `$.env.set`. From either place it can only turn compaction off. It cannot turn compaction back on. Her settings entry therefore cannot undo the earlier choice, and writing a mod that calls `$.env.set` would hit the same limit. She has to look at the place where compaction was disabled in the first place.